Family-history hobbyists using a genealogy agent enjoy the running remarks it makes between record searches, such as "trying the 1911 census next." After the app moved from Claude Opus 4.8 to Claude Fable 5.2, that panel went blank.

The panel reads `text` blocks, which is where both Claude Opus 4.8 and Claude Opus 5 put the words written between tool calls. Claude Fable 5.2 delivers that narration as progress-update `thinking` blocks, at most one before each tool call.

To bring the remarks back, set `thinking.display` in the Messages API request. The value `"updates"`, which is in beta, returns the progress updates as text while the reasoning stays hidden. The value `"summarized"` returns both. Then change the panel to render the `thinking` blocks that appear between `tool_use` blocks, skipping any that are empty.